**Case study: keeping Claude Managed Agents sessions accountable during a pilot**

In this invented example, a small team pilots an agent built on Claude Managed Agents and wants each session tied to a budget line. Sessions belong to a workspace, which is a partition of the organization's Claude API usage.

**Recording ownership.** The team captures the `anthropic-workspace-id` header from the response that creates each session. The Managed Agents APIs return it like other Claude API endpoints, and the accessors used for Messages API responses read it unchanged. The saved value tells the team which workspace a session belongs to.

**Connecting to cost.** That ID also confirms which workspace's usage, cost and rate limits a request counted toward. Each week the lead matches it to the `workspace_id` field in Usage and Cost Analytics API rows. The pilot's sessions turn out to run in the default workspace, and the match still works because those rows carry the same ID for it.

**Locating the work.** To find the pilot's resources in the Claude Console, an engineer looks up the workspace's name at `platform.claude.com/settings/workspaces` and selects it in the workspace picker on a page such as Files (`platform.claude.com/files`). Sessions, files, message batches and skills are found this way.

**Correcting an assumption.** The lead had counted on the default workspace's spend limit to halt the pilot at a set amount. That limit might not count or stop Managed Agents sessions. It has the same gap for Claude Console usage such as playground, and for Claude Code or Claude Desktop usage by members who sign in with a Claude Console account and use the default workspace. The organization's spend limit covers all of it, so the lead reviewed that figure.